# Reading two payloads side by side: key events and bucket events

A single endpoint for organization webhooks (beta, Claude API) can receive events about encryption keys and about storage buckets. The type names follow Admin API vocabulary: a customer-managed encryption key (CMEK) is an *external key*, and a customer-owned storage bucket is *External Storage*.

```json
{
  "type": "event",
  "id": "whe_8c1d5e2a9f4b7036d1e8a5c2f9b40d73",
  "created_at": "2026-11-20T09:14:07.482913Z",
  "data": {
    "type": "external_key.failed",
    "id": "ekey_011CZkZFr7KpXc4nMgSvQh3w",
    "organization_id": "org_011CZkZBj9RsYd3wNcHvKq6t"
  }
}
```

**`data.type`.** For keys, `external_key.failed` says that your key management service (KMS) keeps refusing Anthropic's use of a key, perhaps because someone disabled it or removed Anthropic's access. `external_key.recovered` follows a sent failure event once the key works again. For buckets, `external_storage.failed` reports a failed daily check, and `external_storage.recovered` reports a passed check after that failure event. These events reach only organizations that have organization webhooks turned on.

**`data.id`.** The prefix identifies the resource: `ekey_` for a key, `estrg_` for a bucket, as in `estrg_01SDCCSbTxrXDpWc1phhtcfK`.

**`created_at`.** This timestamp marks Anthropic's first delivery attempt. It is neither the moment a key failed or recovered nor the moment a bucket check ran. Your parser must accept fractional seconds.

**Absent fields.** A key event has no workspace, since one key can serve several. A bucket event omits both the cause of the failure and the workspaces that use the bucket.

You can't ask Anthropic for a sample delivery of any of these four types. Key events start only from a real KMS refusal and bucket events only from the daily check, so a payload like the one above is what you build parser tests from.